HIPAA is one of five common compliance frameworks described in the compliance-tracking skill of Anthropic's Operations plugin, which lives in the GitHub repository anthropics/knowledge-work-plugins. The skill states its focus as healthcare data in the US. Its key requirements, according to the skill, are protection of PHI (protected health information), access controls and audit trails.